**Review comments on an automated dependency update for Anthropic tooling**

*The pull request raises three dependencies at once: the Anthropic Terraform provider, the `anthropic` Rust crate, and the `ant` CLI.*

**On the Terraform provider.** Please don't merge on a passing plan alone. The provider release reported on December 15, 2026 had breaking changes that turned some arguments and attributes into objects. If we set one of them as a string, `terraform plan` stops and we find out at once. If we compare one with a string, Terraform reports no error, and it can change, destroy, or create resources. Go through the provider's changelog for the full list and steps, search our conditions for string comparisons, and read the plan for unexpected actions.

**On the Rust crate.** A minor version bump isn't automatically safe here. The Claude Rust SDK, which we installed from crates.io with `cargo add anthropic`, launched in public beta on December 16, 2026, and its minor releases can include breaking changes until version 1.0. It provides typed requests and responses, streaming, structured outputs, retries, pagination, and OpenTelemetry tracing. Run the tests for each of those that we use.

**On the `ant` CLI.** Our plugin report filters Plugins API results with this Python line:

```python
flagged = [r for r in scan_reasons if r == "credential-exposure"]
```

The list `scan_reasons` holds `content_scan.reason` values. As of December 14, 2026, SDK and `ant` CLI releases that send the `ce-plugins-2026-09-01` beta header got hyphenated values like this one. Requests without the header got underscores, as in `credential_exposure`. If the new CLI release omits the header, this filter matches nothing. Accept both spellings before the upgrade:

```python
flagged = [r for r in scan_reasons
           if r in ("credential-exposure", "credential_exposure")]
```